**Delete file or Delete project: which one do I need?**

*New projects experience, Claude Enterprise. How do these two Compliance API calls differ in reach?*

Delete project is the broad one. It deletes the project together with its remote sessions, its attachments, and the memory that Claude keeps for it, and any running session stops.

Delete file is narrow: it deletes a single project attachment, identified by the file's current ID. Each save gives a file a new ID, so get the current one from List project attachments. If you must keep the file, export it before deleting.

After either call succeeds, the Compliance API stops returning the deleted item, and the stored content is then erased. Some content can still be left behind, such as the original file that a user uploaded to a message in the project.